Two deployments that share a signing key or issuer, or a fleet in which one server lags behind the latest release, aren't ready to have self-hosted Claude Managed Agents obtain OAuth access tokens for agents. You also need an API client aimed at your own server and a suitable authorization server; open-source Keycloak works with additional setup. The MCP server has to speak streamable HTTP at an `https` address such as `https://mcp.example.com/tickets`, free of queries and `%` characters. These conditions come before any setup of workload authorization grants, which are in beta.